To keep a Python process continuously serving a self-hosted Claude Managed Agents environment, begin with two variables: `ANTHROPIC_ENVIRONMENT_KEY` and `ANTHROPIC_ENVIRONMENT_ID`. The key is used twice, once as the async client's `auth_token` and once as the worker's `environment_key`. The class that ties these together is `EnvironmentWorker` from `anthropic.lib.environments`, whose `run()` goes into an asyncio task.

```python
import asyncio
import os
from anthropic import AsyncAnthropic
from anthropic.lib.environments import EnvironmentWorker


async def main() -> None:
    key = os.environ["ANTHROPIC_ENVIRONMENT_KEY"]
    env_id = os.environ["ANTHROPIC_ENVIRONMENT_ID"]
    async with AsyncAnthropic(auth_token=key) as client:
        worker = EnvironmentWorker(
            client, environment_id=env_id, environment_key=key, workdir="/workspace"
        )
        await asyncio.create_task(worker.run())


asyncio.run(main())
```